**Stopping a review finding from being counted as open**

A reply alone does not clear a finding: later reviews keep counting it as open until its thread is resolved. To make this visible, follow-up reviews now carry a note saying so beneath the still-open findings list. The addition appears in the Claude Code 2.1.268 changelog as a change to Code Review.